**Design note: the two Google Cloud offerings for Claude Code**

Google Cloud carries two separate Claude Code providers, and their feature sets differ. Google Cloud (Anthropic managed) reaches the Anthropic-operated Claude API through your Google Cloud project and is selected with `CLAUDE_CODE_USE_ANTHROPIC_GOOGLE_CLOUD`. Google Cloud (Google managed) is the provider you are on if you set `CLAUDE_CODE_USE_VERTEX` to use Google Cloud's Agent Platform, formerly Vertex AI.

Neither offering includes the features that require a Claude subscription, such as cloud sessions and Remote Control. Both also go without Channels, the analytics dashboard, server-managed settings, and the `/design-sync` and `/import` commands.

| Feature | Anthropic managed | Google managed |
| :- | :- | :- |
| Advisor (deprecated, turns off starting in January 2027) | Claude Code v2.1.300 or later | Not available |
| GitHub Actions | Not available | Available |
| Web search | Available | Opus 4, Sonnet 4, Haiku 4.5, and later models |
| Fast mode | Opus 5.5 and later, and Fable 5.2 | Opus 5.6 and Fable 5.2, with region limits |

The region limits on the Google-managed side allow fast mode in the global region and in the US and EU multi-regions. If Agent Platform refuses fast mode, the session runs at standard speed.

A team that depends on GitHub Actions therefore fits the Google-managed offering. A team that wants fast mode on Opus 5.5 fits the Anthropic-managed one.